**Q: We have our own claims feed. What shape does it need to be in before the Claude for Healthcare fraud-detection skill can screen it?**

Map your 837/encounter feed into six tables, following the definitions in the skill's `claims-schema.sql` file:

- `claims`
- `claim_lines`
- `claim_dx`
- `members`
- `enrollment`
- `inpatient_stays`

Those tables go into one database file at this location:

```
~/.claude/data/healthcare/fraud-detection/data-cache/corpus.duckdb
```

LOAD-CLAIMS.md, in the skill's directory in the anthropics/healthcare repository, is the guide for this step. The skill's detectors then read `corpus.duckdb` as the input to the first pipeline stage.